The JSON body of `POST /v1/oauth/token`, the token exchange call of Workload Identity Federation on Claude Platform, looks like this when it names a workspace:

```json
{
  "grant_type": "urn:ietf:params:oauth:grant-type:jwt-bearer",
  "assertion": "<OIDC JWT>",
  "federation_rule_id": "fdrl_...",
  "organization_id": "<UUID>",
  "workspace_id": "wrkspc_..."
}
```

`grant_type`, `assertion`, `federation_rule_id` and `organization_id` appear in every request. The assertion is the OIDC JWT that the workload's identity provider issued, and the grant type never varies. `workspace_id` is conditional: it is required only when the federation rule is enabled for all workspaces or for more than one.